**Status line program: file types and interpreters**

The status line program prints the organization text above the message box in Claude Desktop on third-party (3P). On macOS and Linux it must be an executable file, such as a compiled program or a script that starts with `#!`. On Windows it is an `.exe` file or a `.ps1`, `.cmd`, or `.bat` script. Claude Desktop doesn't check the interpreter that a `#!` line names, so install that interpreter where users can't change it. Python also runs code from the user's folders unless started with `-I`:

```
#!/usr/bin/python3 -I
```